# Code review: recovering `brief.md` from Claude Managed Agents events

**Submitted code** (Anthropic Python SDK, Claude Managed Agents beta; `client` is `anthropic.Anthropic()`, `session` is the session the agent worked in, and `BETAS = ["managed-agents-2026-04-01"]`):

```python
content = ""
for ev in client.beta.sessions.events.list(session.id, limit=1000, betas=BETAS):
    if ev.type == "agent.tool_use" and ev.name == "write":
        content = ev.input["content"]
```

**Finding 1: edits are ignored.** An `agent.tool_use` event records a tool call, and two tools change the file in different ways. A `write` call holds the whole file in `ev.input["content"]`. An `edit` call holds an `old_string` and `new_string` pair instead. If the agent wrote the file and then edited it, this loop returns the version from the last `write` and misses every later change. The final version is the `write` content with each subsequent `edit` applied in order.

**Finding 2: no file filter.** The loop accepts a `write` to any path, so a write to a different file would overwrite `content`. Test that `"brief.md"` occurs in `str(ev.input.get("file_path", ""))`. Put that test and the event-type test in one guard that skips the event, and only then branch on `ev.name`.

**Revised code:**

```python
content = ""
for ev in client.beta.sessions.events.list(session.id, limit=1000, betas=BETAS):
    if ev.type != "agent.tool_use" or "brief.md" not in str(ev.input.get("file_path", "")):
        continue
    if ev.name == "write":
        content = ev.input["content"]
    elif ev.name == "edit":
        content = content.replace(ev.input["old_string"], ev.input["new_string"], 1)
```

The revision replays the file's history. Each `write` resets `content` to the full text, and each `edit` swaps one occurrence of `old_string` for `new_string`, since the final argument to `replace` is `1`.